# Handoff Memo: Our Claude Messages API Service Tier Setup

To the engineer taking over the chat backend:

You will find this call in our Python service, and the `service_tier` line needs some history.

```python
client = anthropic.Anthropic()

message = client.messages.create(
    model="claude-opus-4-8",
    max_tokens=1024,
    messages=[{"role": "user", "content": "Hello, Claude!"}],
    service_tier="auto",
)
print(message.usage.service_tier)
```

Anthropic offers three service tiers for balancing availability, performance and predictable costs. Standard is the default for piloting and scaling everyday use cases. Batch fits asynchronous work that can wait or benefits from sitting outside normal capacity. Priority Tier is limited to organizations with an existing capacity commitment, and we hold one for Claude Opus 4.8.

With `"auto"`, a request uses our Priority Tier capacity when some is available and falls back to our other capacity when it is not. That value is also the default, so we set it only to make the intent visible. Switch to `"standard_only"` for any job that should use only standard capacity and leave the commitment untouched. The final line prints the tier that the request was assigned.

Plan around two limits. First, service tiers are legacy and commitments are no longer sold. We can use ours through the contract end date, and Anthropic sales is the contact if we need guaranteed capacity. Second, check the model before you change it. A commitment covers a specific model version, and service tiers are stable on the Claude API for `claude-opus-4-8`, `claude-opus-4-7`, `claude-opus-4-6`, `claude-opus-4-5-20251101`, `claude-sonnet-4-6`, `claude-haiku-4-5-20251001` and `claude-fable-5`.